**Does the sample boss listener flag everything from the boss, or only some messages?**

Only some. In the email-agent demo (anthropics/claude-agent-sdk-demos, TypeScript), this example listener, a script that runs on `email_received`, needs two conditions: the sender includes `boss@company.com`, and the lowercased subject includes "urgent" or "asap". Otherwise it returns early.

```typescript
export const config: ListenerConfig = {
  id: "boss_urgent",
  name: "Boss Urgent Watcher",
  enabled: true,
  event: "email_received"
};

export async function handler(email: Email, context: ListenerContext): Promise<void> {
  if (!email.from.includes("boss@company.com")) return;

  const subject = email.subject.toLowerCase();
  if (!subject.includes("urgent") && !subject.includes("asap")) return;

  await context.notify(`Urgent from boss: ${email.subject}`, {
    priority: "high"
  });
  await context.starEmail(email.messageId);
}
```

A match sends a high-priority notification and stars the email. The body text isn't checked.